**We keep pending Claude logins in a shared table and accept any callback whose `state` exists there. The values are random, so what's the risk?**

Randomness doesn't help here, because finding the row proves only that some browser started that sign-in. With Sign in with Claude (a Beta Service), `state` is the random value that your back end creates before redirecting to `auth.claude.com` and stores with the user's browser session. When the callback arrives, read the stored value from the session of the browser that made the request, then compare it with the callback's `state`. A lookup keyed on the incoming parameter lets a forwarded link sign your user in as someone else. The cookie that ties the value to the browser needs `SameSite=Lax` so that it arrives on the redirect. On a missing or mismatched `state`, stop and redirect to an error page.